An integrations engineer at a help-desk company added a thorough scan for malicious instructions to the endpoint that receives incoming ticket notifications. Now the sending service reports failed deliveries, even though the endpoint eventually responds.

Anthropic's November 13, 2026 guide "Building always-on agents" addresses this in its advice on the handler, usually an HTTP endpoint, that writes incoming events to an agent's event inbox, a durable list of events. The handler should acknowledge events quickly, because some senders, such as webhook providers, treat slow responses as failures. It can still run lightweight checks, but any deeper verification, such as checking for prompt injection, should be done during the run, the period in which the agent works on the event. Following that advice, the engineer would keep only lightweight checks in the endpoint and move the prompt injection check into the run.